`compartment_id` is a string in the `BetaWorkspace` object returned by the Claude API's beta Create Workspace endpoint (`POST /v1/organizations/workspaces`). It identifies the Workspace's encryption compartment. The value matters when you configure a customer-managed encryption key (CMEK) in AWS KMS and that key isn't bound to a user profile. In that case, reference `compartment_id` in the condition of the KMS key policy so that the key is scoped to this Workspace's compartment.